Files saved from a session's `/workspace` in self-hosted Claude Managed Agents are agent output, which makes them untrusted. Handle them with two precautions: extract them only into a directory that is empty, and keep `git` from running there, whether you type the command yourself or an editor or shell prompt invokes it. You should also verify that the copy captured what you wanted by listing the `.tar` file's contents with `tar -tf`.